Exemption thresholds, final-pay timing and other wage-hour rules differ materially across states and countries, and many are indexed or change yearly, so an answer holds only for the jurisdiction it names. Claude's reply opens with that jurisdiction's researched rule in a single paragraph, with a pinpoint cite and a currency note. A flag follows for close calls or shifting law, then one line if other jurisdictions in the employer's footprint differ and whether materially. This conversational, non-memo format is set by wage-hour-qa, a skill in the employment-legal plugin of Anthropic's claude-for-legal repository.